Testing one targeting lever at a time, with a baseline defined, is the method Claude is told to follow when reviewing audiences for X Ads (Twitter Ads) campaigns. A lever here is a single targeting setting that an advertiser can change. The skill that gives this instruction is `x-ads-audience-review`, part of the X Ads - Automations.app plugin on the Claude marketplace.